**Set up first, then attach a Claude Tag Bundle**

Putting a Claude Tag Bundle on a Slack channel or Slack workspace requires that the channel or workspace has been set up beforehand. The attach request does not do that work, so a channel that has not been set up is never set up as a side effect of attaching. Once the destination is ready, the call to make in the Claude platform's beta organization API is Attach Bundle:

```
POST /v1/organizations/claude_tag/bundles/{bundle_id}/targets
```